**Troubleshooting session budgets in Claude Managed Agents**

A session budget is the spend cap passed as `budget` when a Managed Agents session is created. These entries cover common surprises with it.

**The `budget` parameter or the cost fields on `session.usage` are unavailable in Python.**
Check the SDK version, since both need `anthropic>=0.121.0`. Upgrade with `pip install -U "anthropic>=0.121.0"`. Requests carry the standard `managed-agents-2026-04-01` beta header, passed as `betas=["managed-agents-2026-04-01"]`.

**`sessions.create` fails with `model_not_budgetable`.**
At least one model that the session can run has no public list price. A budgeted session needs a public list price for every model it might use, so review the full set of models involved.

**The session stopped with `budget_reached` and the task looks unfinished.**
Nothing has broken. This stop reason marks a pause: the session waits in `idle`, the container still holds whatever the agent wrote, and tool state and conversation are preserved. Usage reflects all spending so far. Rerunning the work is unnecessary.

**The recorded `list_cost` is higher than `max_list_cost`.**
A small overshoot is expected. The platform enforces the cap between model requests, so the request that crosses the limit completes before the session pauses. A session capped at ten cents (`"amount": "10"`) can therefore report $0.12 against $0.10. When choosing a cap, allow room for that one extra request instead of treating the figure as an exact upper bound.